**True or false: four claims about Claude benchmark results**

Each statement below concerns the measurements in Anthropic's "Optimizing for cost and intelligence" guide for Claude Platform. Decide on an answer before reading the explanation.

**1. Claude Fable 5 scored measurably higher at its default effort than at `medium` on research benchmarks.**
False for the four benchmarks reported together. Effort is the per-request setting that trades cost for intelligence. On WideSearch, DeepWideSearch, BrowseComp and GDPval, the default effort of Claude Fable 5 bought nothing measurable over `medium`. The finding is about that model on those four benchmarks.

**2. If models saw a public benchmark's tasks during training, every model gains the same amount, so the comparison still holds exactly.**
False. Exposure in training can raise scores and change costs by amounts that vary with the model and with the setting. Two configurations in one chart may therefore be affected unequally.

**3. A chart labeled "notional USD" shows the amounts that appeared on invoices.**
False. The label means that each request's token counts were priced at the rates stated for the measurements. The result is a computed cost, and no invoice is being reported.

**4. Costs are normally given at the prices of the day the benchmark ran.**
True. Unless noted, costs are US dollars at the list prices in effect at the time of each run. The Claude Sonnet 5.5 runs of September 24, 2026, are one noted case: their cache reads (input tokens served from the prompt cache) use the model's current price of $0.10 USD per million tokens, not its $0.20 USD launch price.